An investor asked Samir what his crop insurance tool does that a general-purpose rival could not copy, and he had anecdotes but no record. Anthropic's Founder's Playbook for AI-native startups recommends an exercise that produces one. The founder identifies one edge case that a generic competitor would definitely get wrong in their vertical, meaning their particular industry. They then work with Claude Code to build a dedicated test case for it, based on a scenario they have actually seen; the playbook specifies that this is not a unit test. Each time a similar edge case surfaces, the founder adds it. The playbook says the test suite then becomes "a map of your moat," a moat being the advantage that competitors find hard to replicate.